Overwriting an existing file calls for a backup first. In the Claude API's text editor tool, the application makes that backup when Claude supplies `path` and `file_text` for a file that is already there, and the command in question is `create`, which writes new files as well. Returning a file's contents or listing a directory is a different command: it takes `path` with an optional `view_range` and is called `view`. The `path` in either case is untrusted model output and needs validating against the project root.